**What expires after 7 days, and what stays**

Local add-in data without a specific retention rule has no expiry date and remains until the user deletes it or the browser profile gets wiped. One item in local storage does have an age limit: once it is 7 days old, the add-in's next read of it removes it, and a sign-out removes it as well. That item is the sensitivity label list stored by Claude for M365.